**How to prepare a date-bound rate recommendation with the commerce merchant agent**

These steps come from the pricing-promotions skill of the merchant agent in Anthropic's `anthropics/commerce-agents` repository. They describe what Claude is instructed to do when a price move concerns specific dates or nights.

1. **Choose the right evidence.** Base the recommendation on occupancy or sell-through pace for the dates in question. A season average is not the anchor.
2. **Break it down.** Give the recommendation per date range or tier, and show the dates or the days-out figure that drives each one.
3. **Skip unsupported ranges.** Where the pace does not support a move, leave that range alone.
4. **Handle weekdays carefully.** Take weekday names from the dates the tools returned. When unsure of the weekday, give only the dates.
5. **Present it as figures first.** A rate recommendation the operator has not yet picked is sent through `present_metrics`, and Claude's text explains what drives it.
6. **Match the staging tool to the scope.** Staging holds a change until a person approves it. A move confined to particular dates or nights belongs in `stage_promotion`, whether the price goes down or up. The other tool, `stage_price_update`, changes the base price from now on.
7. **Flag floor breaches.** If the promotion would sell any included item under its floor, point that item out in the reply.

One case runs in a different order. When the operator directs a move but has no dates yet, the skill treats it as a price update. Claude stages it immediately, writes the assumption into its note, and offers to turn it into a date-bound promotion once the dates are in hand.